`ANTHROPIC_AUTH_TOKEN` is the environment variable that holds an access token with the `org:admin` scope when you authenticate Claude Platform Admin API calls that way, for example to manage workspace members. Unset `ANTHROPIC_API_KEY` before relying on it. If the two variables are both present, the Anthropic SDK and the `ant` CLI send the API key, so the token isn't the credential used.